**Does an "updated" event mean the secret changed?**

*Q: I spotted `ccr_agent_proxy_credential_updated` in our Compliance API feed and noted it as "API token changed." A colleague says that's wrong. Who's right?*

Your colleague. This activity in `GET /v1/compliance/activities` records a change to a Claude Code agent proxy credential's settings, and only two settings can be updated: the display name and the allowed host patterns, meaning the host names the credential may be sent to.

The secret material, which the agent proxy injects into Claude Code sessions' requests to approved external services, can be replaced only through a rotation. To see when a secret was swapped, look for `ccr_agent_proxy_credential_rotated` instead.